**Why generating inputs matters for improving a prompt**

An ideal input/output pair has two parts, and a realistic input is about half the work of getting one. Such pairs are worth the effort because supplying examples is "perhaps the best way" to raise Claude's performance, in the words of Anthropic's synthetic test data notebook (Claude Cookbook, August 16, 2024, configured for `claude-sonnet-5-5`). The notebook calls this benefit prompt improvement with multishot examples, and its generated test data covers the input side.